# Troubleshooting: Claude Code behaves differently under managed settings

Managed settings are deployed to Claude Code by a platform team, through mobile device management (MDM) or the admin console, and an engineer's own settings can't override them. Each symptom below can follow from a key in that policy.

**Auto mode is missing from Shift+Tab.** The policy sets `"disableAutoMode": "disable"` at the top level. Sessions that would have started in auto mode start in Manual mode (`default`), even with `--permission-mode auto`, a settings file or the built-in default choosing auto. After you approve a plan in plan mode, the offer is auto-accept edits.

**Your permission rules or `--allowedTools` have no effect.** `"allowManagedPermissionRulesOnly": true` causes Claude Code to ignore the allow, ask and deny rules in your settings and the project's, along with `--allowedTools`. You can still pass `--disallowedTools`, which can only restrict.

**Claude Code refuses to start, or refuses sandboxed commands.** `sandbox.failIfUnavailable: true` and `sandbox.allowUnsandboxedCommands: false` make the sandbox a precondition. On your machine, startup is refused if the platform is unsupported or a sandbox dependency is missing. If the sandbox fails later, each sandboxed command is refused. A command that fails inside the sandbox has no retry outside it.

**A host is refused with no prompt.** `sandbox.network.allowManagedDomainsOnly` is `true`, so only the managed `allowedDomains` list counts. Without that key, `allowedDomains` only skips the prompt for listed hosts, and you could approve or add others.

**The repo's hooks never fire.** Under `"allowManagedHooksOnly": true`, hooks in user, project and local settings don't run, including team hooks in `.claude/settings.json`. The ones that do run are hooks defined in managed settings, Agent SDK hooks, and hooks from plugins the managed settings force-enable.